`/plugin-dev:create-plugin`, the workflow command in Anthropic's plugin-dev toolkit for Claude Code plugins, runs in eight phases:

1. Discovery establishes the plugin's purpose and requirements.
2. Component Planning determines the needed skills, commands, agents, hooks and MCP.
3. Detailed Design specifies each component and resolves ambiguities.
4. Structure Creation sets up directories and the manifest.
5. Component Implementation creates each component using AI-assisted agents.
6. Validation runs plugin-validator and component-specific checks.
7. Testing verifies that the plugin works in Claude Code.
8. Documentation finalizes the README and prepares for distribution.